Two readings from a Claude Enterprise MCP tunnel with two installs: one server certificate expires in 12 days, the other in 70. The first points to a certificate that didn't renew, since functioning renewal holds the date at about 30 days away or more; a passed date means it expired. The second proves nothing yet and needs another look when that date is under 30 days off. This per-install test verifies the daily renewal used with a setup token or your own CA (certificate authority).